Someone browsing the Claude plugin marketplace on claude.com for a biomolecular research plugin marked "Anthropic verified" will find one credited as "Made by NVIDIA BioNeMo". That entry sits at https://claude.com/marketplace/plugins/nvidia-bionemo-agent-toolkit, and the name it goes by is the NVIDIA BioNeMo Agent Toolkit.